A courier franchise's developer is filling in the credential that will let a lost-parcel agent call a tracking vendor's MCP server as itself. The vendor's instructions mention an account name, and he wants to get every value right the first time.

His caution pays off, because the fields of a `wag` credential are immutable. This credential type belongs to workload authorization grants (WAG), a by-request beta in Claude Managed Agents. It needs `type` set to `wag` and `mcp_server_url`, the server's `https` URL as declared on the agent.

The account name goes in the optional `aud_tenant` field, which identifies his account on the authorization server, such as `acme-prod`. He sets it if the server requires one, typically when there are several accounts on one server. Changing `mcp_server_url`, `scope`, or `aud_tenant` later means replacing the credential.